**Sandboxed Bash tool prompt without a host list**

The prompt for Claude Code's sandboxed Bash tool was changed in version 2.1.243 (August 25, 2026): it stopped listing the allowed network hosts. The aim was for Claude to attempt a network request and give the user the chance to approve a new host. With the list in the prompt, Claude had assumed that unlisted hosts were blocked.